Imagine a chat interface built on Claude Managed Agents that must tell the user when the agent's turn was refused by a safety classifier. The application needs a moment at which to learn this, and the platform supplies one: because a refused turn ends and leaves the session idle, the refusal is reported on the idle event. Its name is `session.status_idle`. Checking both `stop_reason.type` and `stop_details.type` for the value `refusal` at that point separates refused turns from the rest.